**The final model call in one session errored out around the time we paused. If my first message after unpausing says "stop, do nothing", am I safe? Self-hosted Claude Managed Agents.**

Not reliably. When a session's last model call failed or came back empty, the next message can make the server repeat that call. The agent can then call tools before it has read your instruction. A tool result that arrives late, or arrives twice, can restart a failed model call as well.

You have two ways out. Archiving the session prevents both cases, though it is permanent and can lose `/workspace`. To keep the session, hold back your applications and your own workers, end the unfinished turns after unpausing, and restart those applications and workers only after the last session is done.